**Setting up a Claude Desktop bootstrap server**

A bootstrap server is a self-hosted HTTPS endpoint that returns each user's Claude Desktop configuration. Setup has five steps:

1. Choose how the app authenticates to the server, and follow the steps for that mode.
2. Host an HTTPS endpoint that authenticates and authorizes each caller.
3. Return the caller's configuration as JSON.
4. Put the bootstrap keys, which point at the server, on each device.
5. Open Claude Desktop on a test device, and sign in if the app asks.